Taking back queued text with `Up` interacts with `←`, the key that backgrounds a Claude Code session. If you take text back while `←` is waiting to background the session, the text stays in the input box and Claude Code cancels the switch. If you do it at the moment the session moves, the text disappears with the foreground screen and wasn't sent. Each message you took back is saved as its own entry in command history. To recover one, reopen the session and press `Up` on an empty prompt with nothing queued.